Which combination of model and parameters delivers the most quality per dollar and per second on a particular task? One answer holds that it is almost never "the biggest model with everything turned on," and that measurement alone can settle it. That position comes from `references/sweep.md`, which is not tied to any eval framework and leaves harness specifics to companions like `tau2-bench.md`, written for Sierra's tau2-bench. The file covers Phase 2 of eval-audit-and-sweep, the Claude Code skill used in the Code with Claude conference workshop "Picking the Right Model" (anthropics/cwc-workshops, folder `rightmodel`).